Before a user can report on, audit or draft campaigns from Claude with this plugin, an administrator has to turn the connection on, which is done under Settings > API & Integrations. The user's part comes next, and it consists of signing in on the platform's own sign-in page. That is the connection procedure for the Campaign Monitor plugin in the Claude marketplace.